**Q: I'm a paralegal and new to all this. A colleague told me the claude-for-legal IP plugin has something that watches our registrations and brings up renewal deadlines without my asking each time. Is that right?**

Your colleague is right. The IP Counsel Plugin (`ip-legal`) in Anthropic's claude-for-legal repository includes an agent named `ip-renewal-watcher`. It tracks the portfolio register, which is the plugin's record of your registrations, and surfaces upcoming renewal deadlines at the cadence you choose.

Unlike the plugin's commands, which run when you invoke them, this agent runs on a schedule, and its default cadence is weekly. It computes which renewals, affidavits and maintenance items are due in the next 90 days and posts a ranked deadline report.